**Q: Is there anywhere left that runs Claude Sonnet 4.5? We'd like to reproduce some results from last year with that exact model.**

Amazon Bedrock's `bedrock-runtime` still serves it. Claude Sonnet 4.5, full ID `claude-sonnet-4-5-20250929`, was retired on Nov 30, 2026 on the Claude API and on the platforms that share its schedule: Claude Platform on AWS, Claude Models on Google Cloud (Anthropic managed) and Microsoft Foundry. It is no longer available on any of those four.

Amazon Bedrock sets its own deprecation and retirement schedule, so the Nov 30, 2026 date did not govern it. Don't confuse Amazon Bedrock with Claude Platform on AWS, which followed Anthropic's date. For new work, as opposed to reproducing old results, the current Sonnet is Claude Sonnet 5.6 (`claude-sonnet-5-6`).